# Design Note: Application Control Rules for Claude Desktop on Windows

**Scope.** This note covers Windows devices that run Claude Desktop for Claude for Government and enforce application control through AppLocker or App Control for Business, the product formerly called Windows Defender Application Control.

**Two things need to be allowed.** The first is the `.msix` package. The second is the agent helper, an executable named `claude.exe` that is separate from the app and signed by Anthropic.

**Rule for the package.** Match on publisher or on package family name, not on path, and let the rule accept any version so that it still matches after the app updates. The identifiers are:

| Identifier | Value |
| - | - |
| Package name | `Claude` |
| Package family name | `Claude_pzs8sxrjxfjjc` |
| Publisher display name | Anthropic, PBC |

All three values stay the same across versions and architectures, and they identify the package from the download site as well as the offline installer.

**Rule for the helper.** Claude Desktop runs Chat conversations, Code sessions and tasks in Cowork (its agentic workspace) through `claude.exe`. The helper is active during that work and connects to the organization's Claude for Government host. With the standard installer, the helper is not inside the package: the app downloads it and places it under each user's profile.

When AppLocker executable rules, App Control for Business, or endpoint security software with path-based rules are in force on the devices, add an allowance for `claude.exe` by publisher in addition to the package rule.